**We're designing an agent that makes lots of Claude API calls with tools. What should we build in from day one so prompt caching actually pays off?**

Start from how the cache works: Claude API prompt caching matches on the request's prefix, and a byte change in that prefix invalidates whatever is cached after it. Three design habits follow from that.

First, freeze the system prompt so that it is byte-identical from call to call. A `Date.now()` value or a UUID inside it silently breaks the match. Second, keep the tool order deterministic, so the same tools are always sent in the same sequence. Third, decide deliberately where volatile content (anything that differs between requests) goes, because each change invalidates what comes after it.